# Questions and answers: where Claude Fable 5.1 spends avoidable output tokens

**Why did a one-line change produce a full copy of the file?**
Claude Fable 5.1 has a stronger tendency than Claude Fable 5 to replace an entire text file when a targeted edit would do.

**Is the result wrong when that happens?**
Usually not. The file tends to end up the same. The cost is in output tokens and time, except when the file is short or most of its content is changing anyway.

**What stops it?**
A two-sentence instruction, appended to either the system prompt or the first user message: "The number of tokens used to edit files is best minimized, all else being equal. Therefore, when it will not affect the end result, try to surgically edit a file rather than rewrite the entire thing." For small and medium changes this brings Claude Fable 5.1 in line with Claude Fable 5.

**Is there a similar fix for long thinking at `xhigh` or `max` effort?**
Yes, though it goes in a different place: the end of the user message. The note tells the model that reasoning and reply share a single limit, quoting the request's actual `max_tokens` value, such as 64,000, and that hitting the limit leaves the person with a cut-off response.

**What should the note ask the model to do with its reasoning?**
Understand the request, check the inputs the answer relies on, and settle the structure and other hard decisions. It should not compose the whole deliverable in reasoning and then again in the reply. On prose and code requests, Claude Fable 5.1 thinks much more briefly with this note.